**How to run a report with Claude's advanced Research**

These steps follow Anthropic's description of advanced Research as announced on May 1, 2025.

1. **Connect the applications you want searched.** Research first launched with support for web search and Google Workspace. With Integrations, the feature for connecting apps and tools to Claude that was introduced the same day as advanced Research, Claude can also search any application you connect.

2. **Toggle on the Research button.** The more complex research ability is available when this button is on.

3. **Make your request.** Claude breaks it into smaller parts and investigates each part deeply. The investigation can run across hundreds of internal and external sources. Claude then compiles what it found into one comprehensive report.

4. **Allow enough time.** Anthropic gave a range of five to 45 minutes for a report. Most reports complete in five to 15 minutes. More complex investigations may take up to 45 minutes, and Anthropic characterized these as work that would typically take hours of manual research.

5. **Follow the citations.** Whenever Claude incorporates information from a source, it provides a clear citation that links directly to the original material. Anthropic's stated purpose for this is transparency: you can see exactly where each insight originated and use the findings with that knowledge.